**Q: Our office is split between Windows laptops and Macs. I assumed Claude Desktop was something we could only roll out to the Mac users. Is that right?**

No, Claude Desktop can be deployed on both Windows and macOS, so both groups in your office are covered. The Claude Help Center keeps a separate deployment guide for each platform: "Deploy Claude Desktop for Windows" and "Deploy Claude Desktop for macOS." Use the Windows guide for the Windows laptops and the macOS guide for the Macs. Both guides sit in the General group of the Help Center's Claude Desktop collection, next to the article "Install Claude Desktop."